**`cma-server check-gateway` arguments? Self-hosted Claude Managed Agents, signing key already chowned to root.**

The command tests an MCP gateway by sending it valid and invalid agent identity tokens. A typical run passes three flags:

```bash
sudo ./cma-server check-gateway -config check-gateway.yaml -agent agent_011CYm1BLqPXpQRk5khsSXrs \
  -url https://mcp-gateway.example.com/tickets
```

- `-config` names a settings file made for this command, separate from the server's own.
- `-agent` is the ID of an agent that the gateway allows. Swap in one of yours that has an access rule at the gateway.
- `-url` is the URL to test.

Since root owns your signing key, keep the `sudo` prefix. When the key isn't owned by root, the same command runs without it.